Opting in to a beta capability from C# comes down to naming its flag on the request. Context editing is one example: this beta Claude API feature uses the flag `context-management-2025-06-27`. With the Anthropic C# SDK, the flag is set on the `MessageCreateParams` type in `Anthropic.Models.Beta.Messages`, and the call goes to `client.Beta.Messages.Create(...)` instead of `client.Messages.Create(...)`. The same approach covers anything behind an `anthropic-beta` header. The property that holds the flag is `Betas`:

```csharp
// inside the beta MessageCreateParams initializer
Betas = ["context-management-2025-06-27"],
```